**Bringing a design system into Claude Design**

Since June 17, 2026, Claude Design has kept to a user's design system across projects, and a user who already has one needs a way to bring it in. Anthropic's changelog entry from that date, which covered a beta release, gives a slash command for pulling in the design system. That command is:

```
/design-sync
```